Downloading an agreement and uploading it again before every review is avoidable. When a legal team wants Claude to find and read contracts where they already live, the feature to set up is a connector, which links Claude to an existing tool. Start by adding the system that holds the team's documents; after that, add the one that keeps signed agreements.